To check exactly what Claude has retained from past conversations, a user of the Claude app's memory feature looks in settings, where all memories are gathered together. Changes are made through conversation and can happen at any time: telling Claude to focus on something or to ignore it shifts which memories Claude references. Anthropic's name for this collected, editable record is the memory summary.